**Stale baselines as keep gates**

A stale baseline is a starting score that time or an environment change has separated from the current round of eval hill-climbing on a Claude-powered app. It makes an unreliable gate for keeping or reverting an edit, since identical code commonly drifts a few points between measurement days. The candidate should instead be judged against a no-change control, scored alongside it.